**Why MCP needed Multi Round-Trip Requests**

A Model Context Protocol (MCP) tool sometimes needs more information partway through a call, so the server sends the client an elicitation request, such as a form for the user to fill in. In a load-balanced deployment this created a routing problem. The tool call could land on server instance A while the elicitation response landed on instance B, and A had to discover that answer somehow.

SEP-2322, "Multi Round-Trip Requests," is the Standards Track proposal created on 2026-02-03 to address this. Its status is Final, and it is kept as a historical record of the accepted design; the current MCP specification is authoritative.

The proposal described two workarounds that operators had. One was a persistent storage layer shared across instances, such as PostgreSQL, Redis or DynamoDB. It works, but it is extremely expensive, above all for ephemeral tools, which accumulate no server-side state. A weather tool, for instance, may have no such layer already. The other was statefulness in load balancing, where cookies steer the follow-up to the instance that took the original request. That is often cheaper, yet it needs special load balancer configuration, distributes load unevenly and so raises cost, makes clients propagate cookies, and leaves the tool to match the elicitation with its ongoing call.

Both workarounds depend on an SSE stream, which causes trouble where long-lived connections are unsupported. Both also hold a tool instance in memory on one server indefinitely, while a user's answer may take days or months, or never arrive.

The stated goal was to make the pattern cheaper for ephemeral tools in horizontally scaled, load-balanced deployments, using no SSE stream, persistent storage layer or stateful load balancing. Each request must be processable from its own contents alone.